**We have a batch worker that reads Claude Managed Agents sessions and has no UI. Will it miss content if it never handles event deltas?**

It will miss nothing. Event deltas, a beta feature of Claude Managed Agents, are incremental pieces of response text that let an interface show a live preview during generation. They are a best-effort display aid, and no part of the record depends on them.

The authoritative text is always the buffered `agent.message` event, emitted after the model request that produced it completes. A client that ignores previews still receives a stream that is complete and correct, so your worker can read `agent.message` events alone. If you later add a UI that shows previews, keep treating the buffered event as the record there too.